**Q: For fallback credit, I only need the beta flag on the retry, right? That's the request that spends the token.**

No, both requests need it. Fallback credit, the Claude API feature that discounts a retry on another model after a refusal, is in beta, and `fallback-credit-2026-07-01` must go on the first request as well as on the retry. In the Python SDK you pass it through `betas` on `client.beta.messages.create`:

```python
client = anthropic.Anthropic()
response = client.beta.messages.create(
    model="claude-opus-5-5",
    max_tokens=1024,
    cache_control={"type": "ephemeral"},
    messages=[{"role": "user", "content": "How do I prevent buffer overflows in C?"}],
    betas=["fallback-credit-2026-07-01"],
)
```

Keep the same `betas` line on the retry. Routing both calls through one helper function is an easy way to make sure that neither call omits it.